`@<agent-name>` and `@<repo>` are mentions that control how a session starts from Claude Code agent view (research preview). `@<agent-name>`, anywhere in the prompt, runs that custom subagent as the new background session's main agent. `@<repo>` runs the session in that repository. When one `@name` matches both a subagent and a sibling repository, the subagent takes precedence. A bare first word that matches a custom subagent name also selects it, in the form `<agent-name> <prompt>`, even by accident. Use the `@` form to be explicit, or begin the prompt with a different word to avoid the match.